**Q: Can't Claude just take my time zone from my calendar's default setting when using Anthropic's Small Business plugin?**

No. The plugin's chain-seams guide rules that out, because a calendar's default zone is the zone the account was created in, not where the business is. In the guide's example, the calendar defaults to America/New_York while the business is in Portland, so inferring from the default would place the owner on the wrong coast. The guide instead tells Claude to establish the owner's time zone once and remember it, and to ask the owner if the zone is not known. Times are then converted into that zone for anything outward-facing.